# Troubleshooting: high cost and slow turns through an LLM gateway (Claude Desktop on 3P)

**Symptom.** Turns in Claude Desktop on 3P (third-party) cost more and take longer than expected when requests pass through the organization's LLM gateway.

**Likely cause.** Prompt caching isn't surviving the gateway. Sessions send `cache_control` breakpoints with each turn, and the gateway has to forward those fields or translate them for the upstream provider. Two gateway behaviors break caching: stripping `cache_control`, and changing the system prompt or tool list from one request to the next. In either case the provider reprocesses the whole conversation on every turn, at full input-token cost and with higher latency.

**Diagnosis.** Read the usage fields that the gateway returns or logs for Claude Desktop traffic. Set aside the first request of a session. After that, `cache_read_input_tokens` should be well above zero on most requests. A zero on every request means you should review the gateway's request transformation and caching settings.

**Lifetimes you will see in requests.** In the Claude tab, the breakpoints of the main conversation ask for one hour (`"ttl": "1h"`). A five-minute request isn't necessarily a fault. In Claude Desktop 19.28495.1 or later, a run that a scheduled task's schedule starts can ask for five minutes for the conversation, while the tools and the system prompt still ask for an hour.

**Related symptom: zeros in telemetry.** If the API request event in your OpenTelemetry export shows `0` for both `cache_creation_5m_tokens` and `cache_creation_1h_tokens`, check whether the gateway returns the provider's `cache_creation` object inside `usage`. That object carries the `ephemeral_5m_input_tokens` and `ephemeral_1h_input_tokens` fields, and without it both telemetry values are reported as `0`.